A game studio uses a Claude Sonnet model such as `claude-sonnet-5` to refactor its engine code across dozens of files. Results are decent, but the hardest jobs would benefit from better planning, and the producer asks what the options are for budget and for quality.

Teams already running Sonnet on complex tasks are a good fit for the advisor tool (beta, header `advisor-tool-2026-03-01`). Sonnet stays as the executor that does the work, and a higher-tier advisor model provides guidance mid-generation. The choice of advisor depends on the priority. An Opus advisor keeps total cost similar or lower. Claude Fable 5.2 as the advisor maximizes the quality lift.

In the Messages API, the studio sets the advisor in the `model` field of the `advisor_20260301` tool, for example `claude-opus-5-6`. The pair must be a valid one, and since results depend on the task, the studio should evaluate on its own refactoring jobs.